**`.github/egress-firewall.yaml` in anthropics/claude-code**

`.github/egress-firewall.yaml` is the network allow list of the anthropics/claude-code repository. It names the hosts that GitHub Actions jobs calling Claude may reach, besides any hosts that GitHub's firewall allows by default. The repository's `CLAUDE.md` says to keep this setting in the file:

```yaml
mode: enforce
```

That setting is what makes the firewall block every other host. For adding a new host, `CLAUDE.md` directs coding agents to follow the header of `.github/egress-firewall.yaml` itself.